An analyst preparing a briefing on developer tools has to explain why one code review company picked the language model it did, and she wants the stated criteria and not a guess. Anthropic's case study on CodeRabbit supplies them. CodeRabbit evaluated multiple AI models and chose Claude, and the case study, which does not name a specific Claude version, gives three reasons. One is Claude's superior context management across large repositories. Another is its ability to translate complex technical concepts into clear explanations. The third is its security reasoning with minimal false positives, that is, few alerts about problems that are not real. In her briefing the analyst should present these as the case study's account of CodeRabbit's evaluation, which says the three qualities made Claude the clear choice.